An energy utility's on-call engineer sees a `500` in the log of the job that uploads the outage-reporting plugin. Nobody noted the plugin's state beforehand, so it is unclear whether the newest build in the history came from this run.

When a create-version request in the Claude Enterprise Plugins API fails with a `5xx` other than `503 registration_pending`, the version might have been stored anyway. Finding out requires the plugin's `latest_version_id` from before the upload, so the job should record it first. With the Python SDK:

```python
client = anthropic.Anthropic()

plugin = client.organization.plugins.retrieve("plugin_01Hq3vX8kZcN2mB7pR4tY9wL")
print(f"latest before upload: {plugin.latest_version_id}")
```

This read needs `read:plugins`, and the upload needs `write:plugins`. Logging the value on every run gives the engineer the earlier ID to check against. A `503 registration_pending` is a separate case, in which the version was stored.